**Apply settings from your organization?** is a small window that Claude Desktop opens after sign-in on a machine configured by hand for Claude for Government. It lists a **Gateway base URL**, the address Claude for Government sends the app to use for model inference. The user expands that entry, confirms the address is on the agency's Claude for Government host, and only then clicks **Allow**. Until that click, none of the organization's settings are applied. Choosing **Quit**, pressing Esc, or closing the window exits the app, which asks again at its next launch.